`thinking`, the Messages API field that configures a model's reasoning, involves two code changes on Claude Haiku 5.5. First, `{"type": "enabled", "budget_tokens": N}` becomes `{"type": "adaptive"}`. Second, code that treated the first content block as the answer should pick blocks by their `type`. Claude Haiku 5.5 also runs adaptive thinking when a request has no `thinking` field at all.

```json
{
  "model": "claude-haiku-5-5",
  "max_tokens": 16000,
  "thinking": { "type": "adaptive" },
  "messages": [{ "role": "user", "content": "..." }]
}
```